On a Windows virtual desktop, the virtual machine that Claude Desktop on third-party (3P) uses for tasks has to run inside the virtual machine that already runs Windows. That works only if the hosting platform exposes the capability called nested virtualization. One desktop per pool should be tested with the readiness check, which needs no installation or sign-in. Pools whose desktops reset at sign-out have a further need: each user's Windows profile should be kept.